**Q: Claude Code made me a doc from an artifact template and gave me a link. Is prompting the only way to fix things in it? I'd like to make some edits by hand.**

You can edit it yourself. For an artifact that Claude Code created from a template, the link goes to that template's editor on claude.ai, so open it and make your changes there. Prompting remains available as well: you can keep asking Claude for changes from your Claude Code session. Both routes apply to template-based artifacts, such as those started from the Claude Docs or Claude Design template, so you can use whichever suits a given edit.